**I deleted our `sshHostCommands` entry. That cuts Claude Desktop off from those VMs, correct?**

*I pulled it from managed settings this morning, and on another entry I changed the `id`. I was counting on that to clean up everything for the team.*

Neither change does that. Removing an `sshHostCommands` entry, the setting that lets users create remote machines from Claude Desktop, leaves the sessions on its machines in place, and so does giving the entry a different `id`. Because those sessions still exist, Desktop is still able to connect to the machines. Archiving remains each user's job: ask everyone to archive their own sessions whose details panel shows one of those hosts, and to leave them archived, before your tool deletes the machines.